Adding three senior engineers one at a time, with a milestone gate (a checkpoint condition) attached to each hire, is the course recommended for the fictional TechStart Inc. A preparation phase comes first, making four phases in total. The plan depends on must-have conditions, including a minimum $8M cash balance and an Engineering Manager hired by August 2024. Financial success metrics get a monthly review, while engineering metrics get a bi-weekly one. This staggered recommendation, built on sample figures, is the final recommendation of `hiring_decision.md`, a sample output report from the chief of staff agent example in anthropics/claude-cookbooks.